A list of the programs that each Claude organization uses belongs in a message to Anthropic support or the company's Anthropic account team. The reason is a compatibility limit: certain Anthropic access programs can't be used together with the program that the company is seeking, although the Cyber Verification Program can be. The program with this limit is Enterprise Frontier Safeguards (EFS), a beta offering.